Compaction, a server-side feature of the Claude API, is meant for long sessions. The model writes a summary of the older turns, and that summary stands in for them from then on. Later replies therefore draw on the summary plus the recent turns, not on the original early messages. Because the model's view of the conversation has changed, a team that adopts compaction should run its eval, the test set that scores the application's quality, and check recall: whether details from the summarized turns are still used correctly.